**What do I type in Cowork to get comps, a DCF, or a post-earnings writeup from the financial services plugins?**

Each of those has its own Skill, invoked as a slash command after you install the financial services plugins:

```
/comps [company]
/dcf [company]
/earnings [company] [quarter]
```

`/comps` runs a comparable company analysis, and `/dcf` builds a DCF (discounted cash flow) valuation model; both take a company. `/earnings` generates a post-earnings update report and takes two inputs, the company and the quarter. Replace the bracketed placeholders with your own values. The output is AI-generated financial analysis, so a qualified professional should always review it before it's used in decision-making.